An engineering manager named Sota allocates a few hours a week for two of his staff to contribute to Model Context Protocol (MCP) working groups. One group has just shipped the last item on its plan. The other has shown no activity for a long time. Sota wants to know whether either commitment is open-ended.

Neither one is. An MCP working group is retired when it has completed all planned deliverables, which covers the first group and matches the rule that a working group lasts until its deliverables are complete. A working group is also retired when it has had no active work for a sustained period, which covers the second. These conditions apply in addition to the route in which a Lead or Core Maintainer proposes retirement with rationale and a Core Maintainer or Lead Maintainer approves.